# Covered Models without the 30-day retention period

Seven Claude models carry the designation Covered Model: Claude Fable 5.2, Claude Fable 5.1, Claude Fable 5, Claude Mythos 5.2, Claude Mythos 5.1, Claude Mythos 5, and Claude Opus 5.6. Their default condition is 30-day data retention. The exception is an organization that qualifies to use them with zero data retention (ZDR), and the way to qualify depends on which ZDR arrangement is involved.

## EFS ZDR

The first arrangement comes with Enterprise Frontier Safeguards (EFS) and is in beta. An organization that qualifies for EFS can set it up and call a Covered Model under EFS ZDR. One restriction is firm: protected health information (PHI) must not be sent to a workspace that uses EFS.

## Legacy ZDR

The other arrangement, legacy zero data retention, treats the model families differently.

| Covered Model | Use under Legacy ZDR |
|---|---|
| Claude Fable 5.2, 5.1, 5 | Not available unless Anthropic expressly authorizes it |
| Claude Mythos 5.2, 5.1, 5 | Not available unless Anthropic expressly authorizes it |
| Claude Opus 5.6 | Depends on whether the organization is eligible |

Holding a Legacy ZDR arrangement therefore doesn't settle whether any of the seven models can run under it.

## The data retention exemption

An application route exists for organizations that already have Legacy ZDR. They can apply for a data retention exemption, which concerns supported Covered Models used under Legacy ZDR for internal use. Three platforms fall within the application: the Claude API, Claude Platform on AWS, and Claude Models on Google Cloud (Anthropic managed).